An operations engineer named Tomasz wants his admin panel to show whether each long job runs inside his own process or somewhere in the cloud. So far he has guessed from log timing, which is unreliable.

His application uses the TypeScript Agent SDK, and the `Workflow` tool's output type, `WorkflowOutput`, already answers the question. Its `status` field is `"async_launched"` for a run that executes in-process and `"remote_launched"` for a run dispatched to a cloud session. The optional `taskType` field matches that status, holding `"local_workflow"` or `"remote_agent"`. Each output also includes `taskId`, the background task identifier for the run, which makes a sensible row key.

```typescript
function label(out: WorkflowOutput): string {
  const place = out.status === "remote_launched" ? "cloud" : "in-process";
  return `${out.taskId}: ${place}`;
}
```

Tomasz should still check `error`, since a script that fails its syntax check returns `"async_launched"` without ever running.